Kenji maintains a game server. On his desktop PC, Claude Code uses one MCP server that he added to `~/.claude.json` and another defined in his project's `.mcp.json`. Once he switches to working on the remote host through Claude Desktop, neither server shows up.

He is in an SSH session, where Claude Code runs on the remote machine while he works in Desktop. Desktop doesn't copy MCP servers from `~/.claude.json` or from a project's `.mcp.json` to that machine, so he sets them up there himself. The first server goes into `~/.claude.json` on the remote host, and the second goes into the project's `.mcp.json` on the remote host. He also installs, on that machine, the commands that the two servers run. After that he starts a new session.